The Model Context Protocol (MCP) focuses solely on the protocol for context exchange. It defines how context passes between MCP servers, the programs that provide it, and the AI applications that connect to them. MCP does not dictate how an AI application uses large language models (LLMs), and it does not prescribe how the application manages the context once it has received it.